If Claude has no way to reach the data warehouse, Anthropic's instruction is that it request authentication from the user and go no further. That outcome applies only after two earlier options are ruled out: a managed connection with query and schema tools, which takes priority whenever it is available, and a command-line (CLI) fallback, which comes next if it is installed. This three-level priority order is set out under "Executing queries" in the warehouse skill skeleton appended to Anthropic's June 3, 2026 article on self-service data analytics with Claude.